**curl one-liner to drop a user from a workspace?**

Claude API, from the shell. I already have both IDs.

**Answer:** Use the Claude API's Delete Workspace Member endpoint, one of the beta organization endpoints. Set the shell variables `WORKSPACE_ID`, `USER_ID` and `ANTHROPIC_API_KEY`, then run:

```bash
curl https://api.anthropic.com/v1/organizations/workspaces/$WORKSPACE_ID/members/$USER_ID \
    -X DELETE \
    -H 'anthropic-version: 2026-10-21' \
    -H "Authorization: Bearer $ANTHROPIC_API_KEY"
```

`-X DELETE` sets the HTTP method. The workspace ID and the user ID both travel in the URL path. The first header, `anthropic-version`, is optional, and the second carries your API key as a bearer token. On success the API answers with HTTP 200 and a JSON object that contains `type`, `user_id` and `workspace_id`.